A developer choosing a method to put Zoom video on a web page will find two candidates in the Zoom Video SDK for Web, and only one should be used. Because `renderVideo()` is deprecated, `attachVideo()` is the method to call. This rule heads the list of key points in `video-rendering.md`, a guide that ships inside the `video-sdk` skill of the partner-built Zoom plugin for Claude. That plugin lives in the GitHub repository `anthropics/knowledge-work-plugins`.

```javascript
const videoElement = await stream.attachVideo(
  currentUser.userId,
  VideoQuality.Video_360P
);
```